No dollar figure accompanies a Claude Enterprise member's request for a higher spend limit. An approval tool therefore has nothing to copy from the request, and the admin or the organization's approval policy has to settle on the new limit. That chosen number travels as the `amount` parameter, a string in minor currency units (cents for USD), on the Spend Limits API's approve endpoint, `POST /v1/organizations/spend_limit_increase_requests/{id}/approve`. In the Python SDK's beta namespace, with a key scoped to `write:spend_limits`:

```python
client = anthropic.Anthropic()

increase_request = client.beta.organization.spend_limits.increase_requests.approve(
    "slir_01AbCdEfGhIjKlMnOpQrSt", amount="75000"
)
```